**Error messages as parity surface**

Error text is observable behavior, so a port judged on parity should keep it exact. On that reasoning, the rulebook-guided TypeScript port of toml 0.10.2 (Translation A) narrowly won: it retained the truthiness test `if (!f.write)` and the message "You can only dump an object to a file descriptor". The scratch baseline (Translation B) tested `typeof sink?.write !== 'function'` and wrote "dump() requires a sink with a write() method", turning away truthy non-callable `write` values that Python lets through. The ruling, with a request to codify A's improvised exception mapping as Amendment 8, is row 13 of the run1-toml difference report in Anthropic's code-migration-kit-with-claude-code.